**Anthropic SDK for Go: required Go version**

The Anthropic SDK for Go, the library that connects Go applications to the Claude API, has a minimum language version. It requires Go 1.25 or later, a requirement written as "Go 1.25+". Go 1.25 itself qualifies, as does any newer release. A project still on an older Go version falls below the requirement and should move up before adding `github.com/anthropics/anthropic-sdk-go/v2`.